**Q: I connected my work account to Claude's Microsoft 365 connector and it sees my Teams meetings, but it can't get the transcripts. Did I set something up wrong?**

Probably not. By default, Microsoft doesn't let apps access Teams meeting transcripts, so a Teams administrator has to allow transcript access before Claude can read them. Anthropic has a note on transcript access that you can send to that administrator: https://support.claude.com/en/articles/12542951-set-up-the-microsoft-365-connector#h_0fe490eb1f

With a work or school account, Claude's Teams Calendar access covers reviewing meeting information and, once access is allowed, reading meeting transcripts. It is read-only: the connector has no write access to Teams Calendar, even when write actions are on for your organization. Personal Microsoft accounts don't include meeting transcripts at all.